The session thread stream in Claude Managed Agents (beta) is where a subagent's live previews appear. Open the thread that belongs to that subagent and add the `event_deltas[]` query parameter, shown here with percent-encoded brackets:

```text
GET /v1/sessions/{session_id}/threads/{thread_id}/stream?event_deltas%5B%5D=agent.message
```

The other stream endpoint, the session-level `GET /v1/sessions/{session_id}/events/stream`, takes the same parameter. Opting in is done for each stream connection.